**Resuming long Claude Code sessions feels slow. Has that been worked on?**

Yes. Claude Code 2.1.281, released September 23, 2026, included two improvements to resume time, each for a different kind of session.

The first covered long sessions that read many files. Resuming them got faster, and the restored file cache matched the files as they were read.

The second covered very long sessions that had been compacted. Those also resumed more quickly, and the gain was most noticeable through the Agent SDK and Claude Desktop.

If your slow session either read a lot of files or is very long and compacted, check `claude --version` and update if the number is below 2.1.281.